A stray field that the API doesn't know will get a Bundle's plugins request rejected by the Claude Tag API (beta, for Claude Enterprise organizations only). So will a repository written in a form outside the accepted ones, or a newly added plugin given as anything but its plugin ID. Well-formed input can be turned away too, when the operation has no application to that particular organization, Bundle, workspace, or channel. Read the message and fix whatever it identifies. These failures show up as a `400` with no error code.